A copywriter for a pet-food brand has written a different line for each of her ads: one for puppy owners, another for people with senior dogs. She wants to publish them all to Facebook together from QuickDesign without giving every ad the same text.

The QuickDesign CLI handles per-design customization, such as different captions per ad, through a JSON file passed to the publish command:

```bash
quickdesign meta publish … --designs-json ./ads.json
```

The file is a JSON array with one object per design:

```json
[{"design_id":1234,"caption":"…","headline":"…","cta_type":"SHOP_NOW","target_url":"…"}, …]
```

Each object uses five fields. `design_id` names the QuickDesign design, `caption` and `headline` hold its text, `cta_type` sets the call to action (such as `SHOP_NOW`), and `target_url` is the link. She writes one entry for the puppy ad and one for the senior-dog ad, saves the file as `ads.json`, and publishes.